A yoga instructor signed up for Claude Pro on her iPhone last spring. Her bank has now sent her a replacement card, so she opens Claude on her laptop to enter the new number and also to pull a receipt for her records.

She is looking in the wrong place. When a Claude Pro, Max, or Ultra subscription is bought through Claude for iOS, the Apple App Store handles the payment. When it is bought through Claude for Android, Google Play handles it. In both cases the payment method and the receipts are managed in the app store account, so she should change her card and find her receipts through her Apple App Store account.

The billing steps under Settings > Billing in Claude, such as viewing invoices or updating a card, are for subscriptions purchased on the web.